A technical writer named Tomás starts a long-running skill in a Claude Code Desktop session to check every link in a manual. While it works, he would like to get on with editing a chapter in the same session.

Claude Code 2.1.337 (December 4, 2026) added a "Run in background" action for a skill that is already running. The release made it available in Desktop, cloud and Remote Control sessions, with one exception: it is not offered on third-party providers. Tomás chooses "Run in background" on the running skill.

A second skill of his walks through a glossary, and he wants to watch each of its steps. For that one he adds a line to the skill's frontmatter, the settings block at the top of its file, which keeps the skill in the conversation:

```yaml
background: false
```